Preserved thinking, found on models such as Claude Fable 5.1, checks each thinking block you send back against the conversation that produced it, a test called the prefix check. A summary written by your own code takes the place of the messages that later thinking followed. The thinking in any turn you keep after that summary therefore fails the check. This rule applies wherever the prefix check runs, and it makes no difference whether the application uses the Claude API's on-demand compaction beta.